**Is there any header that shows how much of the remote session budget I have left in the Compliance API?**

The rate-limit headers won't tell you. The remote session endpoints carry a second request budget, keyed to your parent organization, on top of the shared limit of 600 requests per minute. When that second budget refuses a request, any `anthropic-ratelimit-*` headers on the 429 describe the shared limit, so they can show capacity to spare while you are being throttled. The `retry-after` header doesn't reveal the reset time either: on this 429 it is always `1`, a minimum wait. Wait at least that second, and if the 429 repeats, back off exponentially instead of retrying once per second.